**To keep things simple, can I let a normal connector sign-in also cover issuer setup for Claude auto-connect? One token for everything sounds easier.**

No, the two have to stay separate. Express admin setup in Enterprise Managed Auth (auto-connect, on Claude Team and Enterprise plans) lets an administrator register a trusted issuer through the `ema_issuer:manage` scope and a setup endpoint, which your token response names in `ema_setup_endpoint`.

Your server must refuse `ema_issuer:manage` when it is requested in an ordinary sign-in. It must also refuse an ordinary sign-in's token at the setup endpoint. To test this before launch, add the scope to a regular sign-in and confirm the refusal, then send a regular sign-in's token to the setup endpoint and confirm that it is rejected.